Developers who want to turn off Claude's parallel tool calls from C# or Go should look for `DisableParallelToolUse` in their SDK. Those working in Java or PHP will find the option as `disableParallelToolUse`. Both identifiers refer to one underlying Claude API field, which belongs in the `tool_choice` object and is written `disable_parallel_tool_use`.